Every player question in a tabletop role-playing companion is sent to the Claude API with the same long world-lore prompt. The developer changed the app so the repeated text would be billed more cheaply, fired the whole test sample at once, and saw cost go up.

The change was prompt caching, and the test ran on a cold cache. Writing to the cache is billed at 1.25x, so when those writes dominate the sample, a free win reads as a regression.

Validating a caching diff needs a warm cache:

1. Send the sample requests sequentially.
2. Leave the first request out of the measurement.
3. Measure from the second request on, using `response.usage`.

The price of a cache read differs by model, so the developer takes the rate for the model in use from current pricing when converting tokens to cost per task.